Fable, Mythos and the other Claude 4.6 and later models can use a web search tool that has dynamic filtering. A request to an older model, to Vertex, or to a Foundry deployment hosted on Azure takes the other variant. In the Claude API C# SDK, web search is non-beta and is called through `client.Messages.*`. The filtering variant is `WebSearchTool20260318`, and the one for the remaining cases is `WebSearchTool20250305`.

```csharp
// Claude 4.6 and later, Fable and Mythos included
new ToolUnion(new WebSearchTool20260318())

// Older models, Vertex, Foundry deployments hosted on Azure
new ToolUnion(new WebSearchTool20250305())
```